**We were planning to give each pipeline its own admin key so each gets its own Plugins API quota. Will that work?**

It won't add capacity. Plugins API rate limits in Claude Enterprise are counted across all of your organization's keys, so your pipelines share the same 300 reads and 60 writes per minute. These limits are separate from your organization's other Admin API limits.

Passing `organization_id` on a read doesn't move the accounting to the organization you name. Such a read counts against the limit of the organization the key was created in. If the key has no organization of its own, the read counts against the parent organization's limit. Pace your pipelines as a group.